A game developer has a script that posts Claude's closing words to a team chat whenever Claude Code finishes a turn. He attached the same script to failed turns, and the chat now shows lines like "API Error: Rate limit reached" labelled as Claude's summary.

The cause is the `last_assistant_message` input field, whose meaning depends on the hook event. For `Stop` and `SubagentStop` hooks, it holds Claude's conversational output. For `StopFailure`, the event that Claude Code runs when an API error ends the turn, it holds the rendered error text shown in the conversation, such as `"API Error: Rate limit reached"`.

He can check the `hook_event_name` field and, when it is `StopFailure`, post the text as an error notice. The field is optional on `StopFailure`, so the script also needs to handle its absence.